**Q: My app lets users upload photos of receipts and ask questions about them in Spanish or German. Do I have to pick one particular Claude model for that?**

No, any current Claude model accepts that kind of input. Claude is Anthropic's family of large language models, and the latest lineup has four members: Claude Fable 5.2, Claude Opus 5.6, Claude Sonnet 5.6 and Claude Haiku 5.5. Every current model takes both text and images as input, produces text as output, has multilingual capabilities and supports tool use. A receipt photo with a question in German is therefore valid input for all four, and the reply comes back as text. Since these capabilities are shared, you can choose among the models on other grounds, such as price and latency.